**A pairing session: two errors on the way to a Claude API token**

Mara and Devi are connecting a SPIRE-managed pod to the Claude API through Workload Identity Federation. The pod will exchange a JWT-SVID, its signed SPIFFE token, for an Anthropic access token.

**Mara:** I logged in to the node and ran `spire-agent api fetch jwt`. All I got was `no identity issued`.

**Devi:** That's the most common failure at this step. The SPIFFE Workload API attests the calling process, and your host shell is unattested. Try again from inside the pod.

**Mara:** That worked, and the bare token is in `$SVID`. How do I see inside it?

**Devi:** Pipe it through this:

```bash
echo "$SVID" \
 | jq -rR 'split(".")[1] | gsub("-";"+") | gsub("_";"/") | @base64d | fromjson'
```

It picks the payload segment, replaces `-` and `_` with `+` and `/`, decodes the base64 and parses the JSON.

**Mara:** What am I looking for?

**Devi:** The registered OIDC Discovery Provider URL in `iss`, the pod's SPIFFE ID in `sub`, and `https://api.anthropic.com` inside `aud`. We check these before integrating the SDK and run the SDK sample afterwards. With a non-SPIRE implementation, we'd fetch through its CLI or Workload API client and decode identically.

**Mara:** The sample came back with a `401` `authentication_error`. The message is just `Authentication failed`.

**Devi:** That response is opaque. Open the authentication history page in the Claude Console at `platform.claude.com/keys/workload-identity?tab=history` and read the deny reason there.

**Mara:** And how will I recognize success?

**Devi:** The exchange returns an `access_token` starting with `sk-ant-oat01-`.